"Building effective human-agent teams," an Anthropic article by Kristen Swanson of the company's Education team (June 24, 2026), describes an Anthropic engineering team that created rosters to codify the roles of its humans and its AI agents. The team found that specific roles help humans track where responsibility for a task lies. It also found that writing skill files to define an agent's role makes specialization easy and lets people across the company quickly stand up other agents of the same type. As projects got more complex, the team added agents for new areas, including a release manager agent to deal with new software releases.